**Does the AWS profile name on the SSH host have to match?**

Whether the profile name matters depends on which AWS credential kind Claude Desktop on third-party (3P) is configured with for SSH remote sessions, where Claude Code signs in on a Linux or macOS host. For the AWS profile kind, the host must hold an identically named profile. For AWS sign-in through IAM Identity Center (Claude Desktop 20.12914.0 or later), any name works, provided the entry in `~/.aws/config` covers the configured account and role. To set that up, the user needs AWS CLI 2.22 or later on the host, supplies the start URL and SSO region, and runs:

```bash
aws configure sso --use-device-code
```